Zoho Books needs manual inputs in the month-end-prep skill from Anthropic's Small Business plugin even when it is connected. Claude asks for the Profit and Loss export because the connector has no report endpoint, and for a bank statement because it has no bank-transaction feed. The register and the uncategorised count do come from the connector. If Zoho Books is not connected at all, the skill adds a request for the Account Transactions export.